**Q: What numbers belong next to each change after a Claude API cost pass? And what if we never approved paying for test runs?**

It depends on the change's status. One that was applied and measured is reported as expected versus measured cost per task, along with whether the pass rate (the share of tasks meeting your quality bar) held. One whose measurement runs you didn't approve remains a proposal, and it carries its expected savings and its published quality cost in place of measured results. A tradeoff lever, such as lower effort or a cheaper model, stays a proposal in the same way while it still needs an eval. Treat expected figures as directional: measurement on your own project is what makes a number true for it.